**Redeploying after edits to `agents/starter/agent.py`**

`agents/starter/agent.py` is the starter agent's file in the StockPilot workshop (Code with Claude 2026). Every edit to it must be followed by a deploy before evals are re-run, because the agent config lives on Claude Managed Agents' servers and a local edit doesn't update it until redeployment.

```bash
uv run deploy starter
uv run evals --agent starter
```

The before-agent is different. It is the read-only reference, it runs locally on the raw Messages API, and `--agent before` needs no deploy.